**Action Items sheet of the close packet**

The Action Items sheet is Sheet 3 of the close packet workbook from the month-end-prep skill in Anthropic's small-business plugin. It lists any open flags from the skill's checklist in five columns: Category, Date, Amount (in the business's currency), Vendor / Customer, and Description, which says what's wrong and what to do. Category is one of Needs Attention (uncategorized or unreconciled), Missing Receipt, Duplicate or Reconciliation Flag. With nothing open, the sheet shows a single row: "No open action items — books are clean."